A freelance developer has two clients who both want Claude and both ask where to get it. One is launching a brand-new pet-sitting marketplace and wants new models early. The other runs a cinema ticketing system whose bills and staff permissions all live with one cloud provider.

The marketplace fits the first-party Claude API, which suits new integrations and gives full feature access, direct access to the latest models, and Anthropic billing and support.

The cinema fits a cloud platform API on AWS, Google Cloud, or Microsoft Azure. These integrate with the provider's billing and IAM (identity and access management), and they suit existing cloud commitments, specific compliance requirements, or consolidated cloud billing. Feature availability varies by platform, so the developer should check that the chosen platform offers each feature the ticketing system needs.